Five skills belong to the merchant agent of Claude for commerce, an open-source blueprint for commerce agents on Claude: performance insights, inventory and operations, catalog and listings, pricing and promotions, and marketing campaigns. The agent's work for store operators includes a daily digest of what needs attention, such as low stock, slow movers, and order exceptions. It also improves listings and fixes catalog data from material the operator supplies, and it drafts campaigns with audiences, placements, and budget.